**Do PHP and Ruby need a params object or array to set `limit` when listing Anthropic organization members, like Java's builder?**

Neither does. In both SDKs, `limit` on an Admin API list is passed as a named argument, written `limit: 10`. Only the accessor syntax differs.

PHP:

```php
$client->beta->organization->users->list(limit: 10)
```

Ruby:

```ruby
client.beta.organization.users.list(limit: 10)
```

Java, by contrast, builds `UserListParams.builder().limit(10).build()` and passes that in. After making the call, pick how to read the result. To go through all the pages, use `->pagingEachItem()` in PHP (0.55.0 or later) or `.auto_paging_each` in Ruby. PHP's `->getItems()` and Ruby's `.data` cover one page only.